Payload diffing and cache diagnostics share a blind spot in Claude prompt caching: neither can localize an invalidation that happens server-side. One such case arises when thinking is enabled on a model that strips prior-turn thinking blocks, the thinking content from earlier turns. For that reason, when `cache_creation_input_tokens` stays near the full conversation size on each Claude API request, the model and the turn shape get checked before any diff is run.